**Q: Where does Anthropic point people on campus who want learning material about AI?**

Anthropic points them to Anthropic Academy. For students, educators, and administrators in higher education, Anthropic lists four Anthropic Academy resources:

- "AI Fluency for students"
- "AI Fluency for educators"
- "Teaching AI Fluency"
- "AI Fluency: Framework & Foundations"

Anthropic introduces this set on its higher education page with the line "Everything you need to integrate AI thoughtfully into your educational environment."